**Derived fields and the single extraction call**

Derived fields are the LLM-judged booleans in the Claude Cookbook guide "Content policy enforcement with Claude", such as `depicted_person_apparent_under_25`. Claude answers them during the same single extraction call that fills every other field for a piece of content. The rule engine never calls a model to obtain them, so it remains a pure function of rules, fields and context. When the judgment comes back null, the case still routes to review.